**All the MCP tools from our plugins are blocked in Claude Desktop. Our `orgPluginSettings` is an object with `mcpServers` inside. Is that shape wrong now?**

Yes. Claude Desktop v1.40609.0 (2026-08-27) published `orgPluginSettings` as an array and deprecated the `{ "mcpServers": {…} }` record form. Each array entry has these fields:

```
{ "serverName", "tools": [{ "toolName", "permission" }] }
```

The record was accepted until October 7, 2026, 12:00 PM Pacific Time. After that it is rejected, and every plugin-delivered MCP tool is blocked until the value is rewritten. Check your fleet's versions when you switch. Desktop 1.15200.0 and later read the array, while older desktops ignore it and enforce no tool locks.